**Q: My Python code has always grabbed the answer with `response.content[0].text`. The first item is the text, right? It broke after I moved to Claude Sonnet 5.6.**

That assumption no longer holds. Any Messages API response from Claude Sonnet 5.6 can open with `thinking` blocks, the content blocks associated with the model's thinking. When one arrives first, `content[0].text` fails. Omitting the `thinking` parameter doesn't avoid this, because Claude Sonnet 5.6 still runs with thinking.

Select blocks by their `type` instead of their position:

```python
client = anthropic.Anthropic()

response = client.messages.create(
    model="claude-sonnet-5-6",
    max_tokens=4096,
    messages=[{"role": "user", "content": "..."}],
)

for block in response.content:
    if block.type == "text":
        print(block.text)
```

The loop works whether a `thinking` block or a `text` block leads the response.